"The schema and the prompt travel in one request, so surely they are protected the same way." That was the reasoning of an engineer at a home-nursing agency, who planned to name each JSON field after the patient it described when Claude summarized a shift handover.

The two parts take different paths. With structured outputs, the feature that makes Claude's response follow a JSON schema, the Claude API compiles the schema into a grammar. It caches that grammar apart from message content as an optimization, for up to 24 hours counted from the last use. Cached schemas lack the protections for protected health information (PHI) that prompts and responses receive.

So although the feature is HIPAA eligible, the engineer should use neutral property names such as `patient_name` and `handover_note`, avoid PHI in `enum`, `const` and `pattern` values, and let patient details appear only in the prompt and Claude's reply.